**Code review: Claude's budget-check script in a Programmatic Tool Calling run**

With Programmatic Tool Calling (PTC) on the Claude API, Claude writes code that calls tools from the code execution environment. The Python below is excerpted from a script that `claude-sonnet-4-6` wrote in the Claude Cookbook's expense example of November 24, 2025. The tool `get_custom_budget` checks whether an employee has an exception to the standard $5,000 quarterly travel limit.

```python
import asyncio
import json

async def main():
    exceeded_ids = ['ENG001', 'ENG003', 'ENG007']

    budget_tasks = [
        get_custom_budget({'user_id': emp_id})
        for emp_id in exceeded_ids
    ]

    budget_results = await asyncio.gather(*budget_tasks)

    for i, emp_id in enumerate(exceeded_ids):
        budget_info = json.loads(budget_results[i])
        actual_budget = budget_info['travel_budget']
```

**Scope of the ID list.** Three IDs are hard-coded because this was the second script of the run. An earlier script had printed which of the eight engineers were above $5,000, and Claude read that stdout before writing this code. Budget lookups were therefore limited to the three people who needed them.

**Calling convention.** The tool is used as a Python function whose only argument is a dictionary of inputs. The parameter name `user_id` is a key in that dictionary.

**Concurrency.** The list comprehension builds one call per employee, and `await asyncio.gather(*budget_tasks)` runs all of them in parallel. The `await` sits inside `async def main()`.

**Result handling.** Each item in `budget_results` passes through `json.loads` before any field is read. The script indexes `'travel_budget'` on the parsed `budget_info` object to get the employee's actual budget, which the full script then compares with the travel total.